A university IT team wants a chart of where staff use Claude: phones, browsers, terminals, or editors. The developer tries the `User-Agent` header on requests reaching the team's screening endpoint and sees only `anthropic-dlp/1`.

Inference hooks, a Claude Enterprise feature, put this information in the body sent to the AI security server that allows or denies requests. `source.client` names the kind of app:

| Value | Meaning |
| --- | --- |
| `"mobile"` | Phone or tablet app |
| `"desktop"` | Desktop app |
| `"web"` | Browser page, including a phone's |
| `"cli"` | Command-line tool |
| `"ide"` | Code editor extension |
| `null` or absent | Unknown, or none of these |

In prompt frames and tool call frames, the value normally describes the app that sent the user's latest message. In a file frame, it describes the app that uploaded the file. A phone's browser therefore belongs in the chart's web column.